"One change" per round, in hill-climbing a Claude-powered app on an eval, means one hypothesis about why cases fail, delivered in one patch that is kept or reverted whole. The patch may touch many places and still qualify, so a fix at the root of a behavior counts as a single change. Unrelated fixes bundled together do not qualify. Only a breadth pass bundles them, and it is meant for gaps that are each too small to measure alone.